**I figured a pagination cursor is only a position marker. Can I save one from a newest-first listing of Claude Managed Agents sessions and reuse it with `order=asc`?**

That request fails with a 400 error. A `page` cursor from `GET /v1/sessions` in Claude Managed Agents (beta) is opaque, and it encodes the `order` of the request that produced it. The `order` query parameter sorts by creation time and accepts `asc` or `desc`. If you leave it out you get `desc`, so your saved cursor belongs to a newest-first listing and can't be paired with `asc`. To read oldest first, begin a new listing with `order=asc` and no cursor, then follow the cursors those responses return while keeping `order` the same.